Security teams are already stretched, and specialist tasks such as malware analysis demand time they don't always have, while cyber incidents are rising and defenders need to move faster than ever. That is the reasoning Anthropic offers for a webinar it scheduled for January 27, 2027, titled "Best Practices for Government: Cyber Defense and Incident Response with Claude."